A freelance developer who builds online shops for small clients works in Claude Code every day. He has heard that Anthropic's commerce reference ships an add-on for that tool, and he wants to read what is in it before using it.

The add-on is the commerce-builder plugin for Claude Code, and it is part of the anthropics/commerce-agents repository on GitHub. Its files are in `plugins/commerce-builder/`, where it has six skills and four commands. The file `.claude-plugin/marketplace.json` points at that plugin.

These six skills are separate from the agents' own skills. The repository's shopping agent and merchant agent each have five flows in their own `skills/` folder. The repository's `CLAUDE.md` addresses agents working in the repo and names commerce-builder plugin users as part of that audience.